Hana, a test engineer at a company that makes developer tools, keeps a private folder of scripts that check whether her team's Model Context Protocol (MCP) code behaves the way the protocol says it should. She suspects this kind of work would be worth more in a shared place than on her laptop.

The MCP project has such a place. Writing conformance scenarios is one of the listed ways to help, and the scenarios live in their own GitHub repository, `modelcontextprotocol/conformance`, at https://github.com/modelcontextprotocol/conformance.

The work also matters to protocol changes, which go through Specification Enhancement Proposals (SEPs). A Standards Track SEP with observable protocol behavior needs a conformance scenario to reach Final. Since each repository sets its own contribution rules, Hana should read them first, and for anything larger than a small bug fix she agrees on the approach in an issue before writing code.